`context.WithTimeout` and `option.WithRequestTimeout` work together in the Anthropic Go SDK to give a call two limits. The context deadline covers the request and all of its retries, and it doesn't start over when a retry begins. The request option bounds each attempt. Below, the call has 5 minutes overall and 20 seconds per try.

```go
ctx, cancel := context.WithTimeout(context.Background(), 5*time.Minute)
defer cancel()
message, err := client.Messages.New(
	ctx,
	anthropic.MessageNewParams{
		MaxTokens: 1024,
		Messages: []anthropic.MessageParam{
			anthropic.NewUserMessage(anthropic.NewTextBlock("What is a quaternion?")),
		},
		Model: anthropic.ModelClaudeOpus5_6,
	},
	option.WithRequestTimeout(20*time.Second),
)
```